An engineer building an internal helper for a furniture manufacturer has separate instruction sets for invoices, shipping labels and warranty letters. He worries that offering all of them means Claude must read every word at the start of every conversation, so he considers swapping them in by hand.

Agent Skills already load in stages. At startup, only the metadata of all Skills is pre-loaded, meaning each Skill's name and description. Claude reads a Skill's main instruction file, `SKILL.md`, only when that Skill becomes relevant. It reads any additional files only as needed.

He can write one Skill for each job. When a user asks for a shipping label, the full invoice and warranty instructions stay unread, and only their names and descriptions occupy context from the start. Each description should say what the Skill does and when to use it.